**Q: Our people have started running Cowork sessions from their phones and browsers. Is there any way for me, on the compliance team, to get those into our audit process?**

Yes, if your organization is on Claude Enterprise. On August 3, 2026, Anthropic announced that Cowork sessions started on claude.ai web or mobile are available through the Compliance API. Claude Enterprise organizations can retrieve the transcripts of those sessions, which lets compliance teams include them in their audits. The feature was released in beta. Two endpoints are involved, one that lists sessions and one that returns a single transcript, and they work with the Compliance Access Key your organization already has, with the `read:compliance_user_data` scope.